**Q: If I hand my pay bands to the /comp-analysis skill in Anthropic's HR plugin, it checks them against the market too, right? Not just against each other?**

Right. When you upload a CSV or paste your comp bands (the pay ranges your company uses), the skill has Claude do three things with the data: analyze placement, identify outliers and compare it to the market. The skill's own wording for this option is "Upload a CSV or paste your comp bands. I'll analyze placement, identify outliers, and compare to market." Either format works, so a file is not required if you would rather paste the bands into the conversation. The skill is part of the HR plugin in the anthropics/knowledge-work-plugins repository.